**If I connect my Ramp account through the Ramp listing in the Claude marketplace, I can manage company cards and approvals even as a regular employee, right?**

The listing doesn't say that. It describes two levels of use. A user who connects a Ramp account can "analyze spend and handle receipts, expenses, bills and more." Company-wide management is given to admins in a separate sentence: "Admins can also manage approvals, cards and accounting across the company." As a regular employee, the part that applies to you is spend analysis and handling receipts, expenses and bills. Managing approvals, cards and accounting across the company is what the listing attributes to admins.